The `source` picker in the header of Claude Code's diff panel narrows the panel to one turn's edits. Click it, choose a turn with `Up` and `Down`, and press `Enter`. Turns are labeled `T1`, `T2`, and so on, and choosing `Current` returns you to the working tree. The picker appears once Claude has edited files. The panel itself opens with `/diff` and needs fullscreen rendering and Claude Code v2.1.287 or later.